Blaze SQL, also written BlazeSQL, is a plugin listed in the Claude marketplace. Its listing says that it lets Claude query a company's database or data warehouse "with all the necessary context to get the correct answers." The plugin is therefore presented as two things at once: a way for Claude to run queries against stored business data, and a supply of the context that those queries depend on.